Every morning Oksana, who works on a compiler's optimization passes, opens Claude Code and selects the top reasoning setting again, because yesterday's choice is gone.

That top setting is the `max` effort level. When you pick `max` in a Claude Code session, it applies to that session only, unlike `low`, `medium`, `high` and `xhigh`, which an interactive session on your machine can save as a default. To keep `max` across sessions, Oksana sets an environment variable:

```bash
CLAUDE_CODE_EFFORT_LEVEL=max
```

`CLAUDE_CODE_EFFORT_LEVEL` comes first in Claude Code's order for resolving effort, so it takes priority over a level picked with `/effort` or passed with `--effort`. She should test before adopting `max` broadly, since it may show diminishing returns and is prone to overthinking.